A user who cancels a sign-in through the operating system's Microsoft Entra broker, waits until it times out, or has no network connection won't see a browser open in Claude Desktop on 3P. That holds even for LLM gateway and Amazon Bedrock sign-ins with the fallback turned on. Two other brokered inference flows, Microsoft Foundry and Workforce Identity, can't fall back to the browser in any case. These are the limits of the `browserFallback` field, which needs Claude Desktop 19.28495.1 or later.